**No cold cache in the Claude Cookbooks latency notebook's final run**

Writing each setting's prompt cache before its tasks began meant that no counted attempt in the final run of the Claude Cookbooks latency optimization notebook met a cold cache. All attempts ran with prompt caching on, and all 16,632 of those run count. They span 3 rounds and 36 settings and are stored one per line in `race.jsonl`, under `latency_optimization/results` in anthropics/claude-cookbooks.